**`tool_result`-only delivery doesn't close the `user` message route**

`tool_result` blocks may be the only place where an application sends results on the Claude Messages API, yet outside text can still enter through a `user` message. A log that a user pastes and a message that the application relays are both examples. While an async call is running, Claude sometimes treats such text as that call's result. The rule matches the one for tool output: don't rely on Claude's reading of the text to hold a risky step back.